After registering a storage bucket, a developer at a video-captioning service expects records of Anthropic staff access to start, and nothing appears. He wants to know which action flips it on.

Those records come from Access Transparency, a Compliance API record of access to your data by Anthropic personnel. Registering a bucket alone doesn't start it. For platforms offering Enterprise Frontier Safeguards (EFS), it turns on for a new or existing workspace after any of these:

* Turning on EFS
* Turning off Anthropic Human Review
* Attaching a bucket
* Attaching a customer-managed key

While Human Review is on, Anthropic can refuse to attach either the bucket or the key. Once triggered, Access Transparency stays on permanently for that workspace. This applies on Claude Platform, Claude Platform on AWS, and Claude Models on Google Cloud (Anthropic managed).